**One manifest key, two backends: `gateway_auth_source=entra` for a gateway and for Foundry**

The Claude Office add-in can replace a static secret with the user's Microsoft Entra access token in two deployments. Both use the manifest key `gateway_auth_source=entra`, passed to the `build-manifest.mjs` script in the `claude-for-msft-365-install` plugin. In both, the token travels as `Authorization: Bearer` on every call and is re-acquired before expiry.

| | LLM gateway | Foundry direct (keyless) |
|---|---|---|
| Secret replaced | `gateway_token` | `azure_api_key` |
| Backend named by | `gateway_url` | `azure_resource_name` |
| `entra_scope` | `api://<resource-app-guid>/access_as_user` | `https://cognitiveservices.azure.com/.default` |
| Who validates | The gateway, checking `aud` and `scp` against its own API resource | Azure |
| Other keys | `entra_sso=1`, `graph_client_id` | `entra_sso=1`, `graph_client_id` |

The gateway variant suits gateways that already validate Entra JWTs. It also makes a bootstrap hop unnecessary, and users get zero-input SSO. Its build command is:

```bash
node "${CLAUDE_PLUGIN_ROOT}/scripts/build-manifest.mjs" office manifest.xml \
  gateway_url=https://llm-gateway.your-org.example \
  entra_sso=1 \
  graph_client_id=<client-app-guid> \
  entra_scope=api://<resource-app-guid>/access_as_user \
  gateway_auth_source=entra
```

In the Foundry variant, the token's audience is `cognitiveservices.azure.com`. After validating it, Azure confirms that the user has the Cognitive Services User role on the resource, which means no key is kept anywhere. A direct Foundry connection normally relies on the resource's static key. For keyless mode that key should be left out of the build, and if `azure_api_key` appears together with `gateway_auth_source=entra`, it is ignored.